**I've granted access** is what you click in Anthropic's Verification Portal once the verification setup has finished in your cloud account. From that point the portal saves the linking attempt, though only in the browser you're using. Run the setup itself exactly as the portal shows it, because verification looks for precisely that setup.